**No approval check after adding a policy**

Two simple causes can explain a missing approval check after you add a policy for Claude Approvals, which reports who still has to approve a GitHub pull request. The first is placement: Approvals reads the policy from the repository's root on the default branch, with `version: 1` set, at the path `.claude/approvals.yml`. The second is inactivity: a pull request that has seen no activity since the policy merged needs a new commit pushed to it.